**Q: Can users watch what Claude is reasoning about before the final reply shows up?**

Yes, by streaming thinking summaries. Your application shows a summary of Claude's thinking as it arrives and then shows the answer. Set `display` to `"summarized"` in the `thinking` field, since many models default to `"omitted"` and return no thinking text. Route content by block `type`, and read the answer from `text` blocks.

Claude Opus 5.6 and Claude Sonnet 5.6 deliver each summary after the reasoning ends, and no request setting changes that. They can also return an empty block with `"summarized"`. To fill the wait, stream an estimated token count (beta), or request thinking titles in place of summaries with `"titles"` and the `thinking-display-titles-2026-12-01` beta. Reset client or proxy timers on every event, or raise the timeout.